**Why Claude Code exits after you decline organization settings**

Declining centrally delivered settings ends the program: Claude Code quits when a user rejects server-managed settings that require approval. The question comes up in interactive sessions that can display a prompt but miss the conditions under which v2.1.315 or later skips it. Examples are a session whose settings fetch authenticates through a Claude apps gateway sign-in, one that uses `CLAUDE_CODE_OAUTH_TOKEN`, and one that uses an API key. The prompt shown in these cases, before the settings take effect, is called the security approval dialog.